Image captions for a stock photo catalog are written by a batch script that was tuned to `top_p` 0.95. Its owner swaps in `claude-opus-4-7` through the OpenAI SDK, gets a 400 error, and guesses that adding `temperature` might help.

That guess would trigger a 400 error of its own. Anthropic's OpenAI SDK compatibility layer passes `top_p` through to the model, and two limits apply. First, Claude 4.7 and later models and Claude Mythos Preview accept only the default, `0.99`, and return a 400 error for any other value. Second, a request that sets both `temperature` and `top_p` is rejected with a 400 error as well. Since `0.99` is already the default, the clean repair for `claude-opus-4-7` is to delete `top_p` from the call.